Owners do not always want to place every supplier's order at the same moment: one vendor's order might suit today while another's can wait until next week. Asking for a single all-or-nothing yes on the whole list of items to buy tends to produce a refusal. To avoid that, Claude asks for approval of each vendor's purchase order separately, an instruction that comes from the inventory-planner skill of Anthropic's Small Business plugin.